Old parish registers arrive at a genealogy website in batches of several hundred scanned transcripts. Its developer wrote a loop that hands each transcript to an agent, waits, and then stitches the answers into one family index. The loop needs rewriting for every new kind of request.

Dynamic workflows, a beta feature of self-hosted Claude Managed Agents, move that coordination to the agent. Faced with a large task, the agent writes a script that starts many agents and combines what they return. Here it might start one agent per transcript and merge their findings. The self-hosted server executes the script in the background, and that execution is called a workflow run.

The feature is on by default for agents whose multiagent type is `multiagent_20261001`. The script runs inside the server's process with no sandbox around its interpreter, so the team should accept that before relying on it.